The organization switcher in Claude for Government lets a tenant administrator choose which organization they are managing in the organization admin portal. It appears at the top of the admin view, and it shows up when the tenant has more than one organization. Tenant administrators are able to open the organization admin portal for any organization in their tenant.